Whether an internal investigation is privileged turns on its structure, so no label on a memo can guarantee it. A file in an unparseable format goes to manual review instead of being processed. Disciplinary decisions are left unmade, because the work supports the attorney's findings rather than the action HR takes. These three limits are declared by the internal-investigation skill, part of the employment-legal plugin in Anthropic's claude-for-legal repository.